`wss://bridge.claudeusercontent.com` is the bridge endpoint that Claude Desktop uses, and the Claude in Chrome browser extension connects to it as well. The extension also connects to standard telemetry services. These connections come in addition to the Claude endpoints that carry its chat traffic. A Team or Enterprise organization with a restrictive network environment needs to allow them.